**Creating gateway user records at first sign-in**

LiteLLM rejects a Claude Desktop single sign-on user who has no LiteLLM user record. One fix is to create each record yourself, using the person's `oid` (or `sub` for Okta) as the user ID. If the LLM gateway holds no existing records that you need to preserve, it can instead create them as people sign in for the first time. In LiteLLM, that takes one extra line in the `litellm_jwtauth` block, added without removing anything that validates the token:

```yaml
general_settings:
  enable_jwt_auth: true
  litellm_jwtauth:
    user_id_jwt_field: oid
    enforce_rbac: true
    user_id_upsert: true
```